**Telling which thread received a confirmation or tool result**

In a Managed Agents session (beta, Claude API), a tool confirmation or a custom tool result is routed either to a subagent thread or to the primary thread. If it went to a subagent thread, the server records that thread on the event; if it went to the primary thread, no thread value appears. The field that carries this on `user.tool_confirmation` and `user.custom_tool_result` events is `session_thread_id`, and it is the server that fills it in.